Scheduled deployments on Claude Models on Google Cloud (Anthropic managed) outlive their creator's access. A scheduled deployment is the Claude Managed Agents (beta) resource that starts agent sessions on a cron schedule, and on this platform it keeps running after the Google Cloud access of the person who created it is revoked. Stopping it requires acting on the deployment itself. Pausing suppresses its scheduled triggers until an unpause, and archiving ends the schedule permanently.